**Intended destination of a Beta extension (SEP-3392)**

The intended destination is a statement that each Beta Model Context Protocol (MCP) extension makes under SEP-3392 (Extension Lifecycle, created 2026-09-25): Core or Stable. An extension heading for Core will later be defined by core protocol revisions, and its identifier will stop being advertised. One heading for Stable stays an extension. Implementers use the statement to decide how deeply to adopt the extension. It is not binding, since Beta exists to gather the evidence that decides the outcome.